A `429` from a Claude Plugins API upload call does not prove that the plugin files are absent from the server, and neither does a `409` lacking an `error_code`. The status that application code receives may belong to the third of three attempts, while a previous one stored the files. In both cases, look for a stored upload before trying again. The hidden attempts come from the default retry behavior of the SDK and the `ant` CLI.